`anthropic-slab` and `anthropic-media` are two of the four S3 Inventory configurations that the Enterprise Frontier Safeguards (EFS) Terraform file adds to a customer-held Amazon S3 bucket. They cover `slab/` and `media/` and deliver under the `inventory` prefix. The other pair, `anthropic-safeguards-slab` and `anthropic-safeguards-media`, cover `safeguards-data/slab/` and `safeguards-data/media/` and deliver under `safeguards-data/inventory`. All four share these traits: `frequency = "Daily"`, `included_object_versions = "All"`, `format = "Parquet"`, and a destination that is the same bucket being inventoried.